To see every outreach sequence available in Apollo.io from Claude Code or Cowork, a user of the Apollo plugin can type the first command below, which bypasses input parsing. To fill a sequence, the user instead says who to target and names the destination, as the other two sample commands do:

```
/apollo:sequence-load list sequences
/apollo:sequence-load SDR managers at fintech startups → Cold Outreach v2
/apollo:sequence-load add 20 VP Sales at SaaS companies to my "Q1 Outbound" sequence
```

All three invoke the `sequence-load` skill, whose frontmatter sets `user-invocable: true` and `argument-hint: "[targeting criteria + sequence name]"`.